**Oops. I archived the wrong scheduled deployment. What do I call to bring it back or edit it?**

Archiving can't be reversed. For scheduled deployments in Claude Managed Agents (beta), archive is terminal: the schedule has ended and the archived deployment cannot be modified. To have that job run on a schedule again, you would create a new deployment with its agent, environment, initial event and `schedule`.

Whenever a schedule might be needed again, pause it instead. A pause suppresses scheduled triggers until you unpause, and the schedule then continues from its next occurrence. The Python SDK calls differ only in the method name:

```python
client.beta.deployments.pause(deployment.id)    # can be unpaused later
client.beta.deployments.archive(deployment.id)  # terminal
```